**An acknowledgment in seconds and a brief minutes later, on one response**

The research analyst in the Chat SDK × Claude Managed Agents quickstart shows its acknowledgment in the browser within seconds and delivers the finished brief minutes afterward, both on a single response. It manages this without `ANTHROPIC_WEBHOOK_SIGNING_KEY`, an Anthropic webhook or a platform webhook. The web adapter leaves the response to the `useChat` POST at `/api/chat` open until the handler returns, while the bridge inside that handler keeps an Anthropic SSE stream open and passes each `agent.message` to `thread.post()` as a separate text part. The anthropics/claude-quickstarts notes call this pattern "Two held streams, no webhooks".